**Q: Keyless auth for Claude Code Action: where do I start, and who's allowed to?**

Start in the Claude Console, under Settings → Workload identity. Keyless authentication here means Workload Identity Federation, in which Claude Code Action exchanges the workflow's GitHub Actions OIDC token for a short-lived Anthropic access token. The Console setup is done once and requires admin access to your Anthropic organization.

The first step is to register an issuer for GitHub Actions with these values:

- Issuer URL: `https://token.actions.githubusercontent.com`
- JWKS source: `discovery`

Once the issuer is registered, the remaining Console steps are creating a service account and creating a federation rule that targets it.